The 10x Genomics MCP Server Documentation is the reference for people using the 10x Genomics integration with Claude. It offers sample prompts, prompting best practices, and more details on accessing the integration. The integration itself is a desktop extension in the Claude Desktop App that lets researchers run single cell genomics workflows on 10x Cloud Analysis through conversation.